Midpage Legal Research, a plugin in the Claude marketplace for US legal research and litigation work, provides six tools. Their names are `search`, `getCaseDocument`, `analyzeCaseDocument`, `analyzeCaseDocket`, `searchLaws` and `analyzeLaw`. The plugin connects Claude to US case law, statutes, regulations and agency guidance, and it requires a Midpage account.